**Running the preserved thinking migration prompt**

Claude Code has a prompt that reviews your code for preserved thinking problems. Preserved thinking ties a thinking block to the `system`, `tools`, and messages that came before it. Update Claude Code first:

```text
claude update
```

Then, in the repository that builds your requests, enter:

```text
/claude-api preserved-thinking-migration
```

If you use a different agent, give it Anthropic's guidance on changing tools or instructions without failing the prefix check. Ask it to fix each place where `system`, `tools`, or an earlier message changes between requests.